While an agent is pricing a taco menu for a food-truck planning app, the owner decides to sell dumplings instead. The app has to abandon the taco job and begin the new one without waiting for further revision rounds.

The taco menu is an outcome in Claude Managed Agents (beta, header `managed-agents-2026-04-01`): a goal that the agent iterates on while a grader scores it against a rubric. A session supports only one outcome at a time, so the current one has to be stopped first.

The app sends a `user.interrupt` event. This pauses work on the taco outcome and sets the `result` (`Result` in C# and Go) of the `span.outcome_evaluation_end` event to `interrupted`. After that event arrives on the stream, the app sends a new `user.define_outcome` event with the dumpling description and rubric.